**I believe PR Steward and Claude Approvals won't start acting on our repos unless we deliberately set them up. Is that so?**

Yes. Each of these two Claude Ship agents from Anthropic needs a deliberate step first. PR Steward, which works on review feedback, failing checks and merge conflicts, stays off until an admin turns it on. Claude Approvals, which applies a team's rules on who signs off, runs only on repos that contain a policy file. A GitHub repo with no policy file gets no Claude Approvals activity, and without an admin's action PR Steward does nothing.